An HTTP 200 status with a body like `{"id": "sesn_011CZkZAtmR3yMPDzynEDxu7", "session_id": "sesn_011CZkZAtmR3yMPDzynEDxu7", "type": "session_deleted"}` indicates that a Managed Agents session on Amazon Bedrock was permanently deleted. The `sesn_`-prefixed identifier shows up twice in this sample, under `session_id` and under the deprecated `id`, which `session_id` replaces. Such a response comes from the Claude API's beta Delete Session (Amazon Bedrock) endpoint.